Signing in with Claude is a beta feature that Claude Models on Google Cloud (Anthropic managed) doesn't support. The Anthropic organization that setup creates for your Google Cloud project therefore can't be the home for an app that offers it. To support signing in with Claude, create the app in an organization on the first-party Claude API.